**How far EFS reaches**

Turning on Enterprise Frontier Safeguards (EFS, beta) for a workspace on Claude Platform on AWS covers every request to every model in that workspace. To apply EFS to part of your traffic, split the traffic across separate workspaces and enable EFS only where you want it. One workspace is excluded outright: the Default Workspace can't use EFS.